**Pull request description: route linking errors to next steps (Go)**

**Context.** Our app uses linked billing in Claude Platform OAuth (beta) to connect a customer's Claude organization to one of our user profiles. This change adds a plain Go helper that maps `error` and `error_description` to an action.

```go
import "strings"

func nextStep(errCode, desc string) string {
	switch errCode {
	case "access_denied":
		if strings.Contains(desc, "the request cannot be approved for this organization") {
			return "ask the person to select another organization"
		}
		return "check app settings, then report that linking didn't complete"
	case "user_profile_already_linked":
		return "review the existing connection with the customer"
	}
	return "unhandled"
}
```

**Call sites.** Two places call `nextStep`. The redirect handler does, since `error=user_profile_already_linked` arrives there with our `state` value when the person returns. The code exchange does too, because the token endpoint returns that error if the conflicting connection was made after the approval. The pushed authorization request has no such branch: it succeeds, so the conflict can't be caught there.

**The special case.** One `access_denied` description blames the selected organization, which can't approve our app. Picking a different organization is the fix.

**The default `access_denied` path.** We verify **Who can link** and **Test users** first. Then the screen says linking didn't complete, prompts the person to check their signed-in Claude account and their role in the organization, and offers a retry built on a new pushed authorization request.

**Known overlap.** If we send a profile already linked to an organization the person can't approve for, either branch can fire: `access_denied` when the approval page offers no organization and they return, or `user_profile_already_linked`.